**Q: We run an in-house search service. What does it have to look like for Claude Desktop on 3P's web search connector to call it?**

It needs a POST endpoint that accepts `{q}` JSON and responds with a `results[]` array. Put that endpoint in the `customUrl` field of a `managedMcpServers` entry whose `server` is `websearch`, and set `provider` to `custom`:

```json
{
  "name": "internal-search",
  "server": "websearch",
  "provider": "custom",
  "customUrl": "https://search.example.com/query"
}
```

The `customUrl` value is used only when `provider` is `custom`. Setting it alongside `brave`, `tavily` or `exa` does not redirect those providers. `custom` is also the one provider for which the connector does not require an auth header.